Claude in Chrome is included as a connector in the Claude desktop app and is ready to use when the user enables it. It can be turned on in any conversation. With it on, Claude can navigate, click, and fill forms in the user's browser from the desktop app, so a task can be started without switching windows.